Go code that lists the memories of a memory store should not expect a page of `anthropic.BetaManagedAgentsMemory`, the type returned when one memory is created, fetched or updated. In the Anthropic Go SDK's beta API, the listing holds items of a union type, `anthropic.BetaManagedAgentsMemoryListItemUnion`, wrapped in `*pagination.PageCursor`. The method behind this listing is `client.Beta.MemoryStores.Memories.List`, called with the store's ID.

```go
// params is an anthropic.BetaMemoryStoreMemoryListParams
// page is *pagination.PageCursor[anthropic.BetaManagedAgentsMemoryListItemUnion]
page, err := client.Beta.MemoryStores.Memories.List(ctx, memoryStoreID, params)
```